**Development tasks Claude Code performs from a description**

Claude Code adds features and fixes bugs when the user describes the goal in natural language. Beyond that, it can refactor code, write tests, update documentation and review the user's changes. Example prompts for a terminal session:

```text
add input validation to the user registration form
there's a bug where users can submit empty forms - fix it
write unit tests for the calculator functions
update the README with installation instructions
review my changes and suggest improvements
```

Anthropic suggests talking to Claude as one would to a helpful colleague.